**Which colors and logo go on a Linked billing button?**

A designer preparing a billing settings screen may need the colors and logo for the button that accompanies Linked billing, the beta Claude Platform OAuth feature for charging Claude API requests to a customer's own Claude organization. Neither has to be guessed. Anthropic's OAuth apps documentation specifies both, next to the markup and styling code, for the "Link your Claude organization" button. Teams should keep in mind that Claude Platform OAuth is prerelease software whose behavior, parameters and endpoints can still change, and that it might not be suitable for production.